**Who you are and how you use Claude: the two halves of the EFS application**

Anthropic approves companies for Enterprise Frontier Safeguards (EFS), a beta program, through an application in its Verification Portal. The details that it collects fall into two groups, and most of them sit with teams other than the applicant's, so requests should go out early.

The first group establishes identity. An applicant who hasn't yet verified their identity in the portal provides a government ID and a selfie. Legal supplies the legal name and addresses, the country, number and date of registration, and the majority owner along with any record of ownership. Finance contributes one or more publicly available figures, with the source, chosen from revenue, valuation, funding raised and number of employees.

This group changes for universities and public bodies. A private university adds an accreditation ID and may omit the registration number. A public university adds that ID and a government web page naming it, and may omit the registration number, majority owner and finance figure. A public body gives the government page and may omit the finance figure, majority owner and registration details. Registration details remain required from a separate legal entity and from a government-owned or controlled lab, enterprise or fund.

The second group describes usage. Cloud admins list the IDs of other Claude organizations, AWS accounts, Google Cloud projects (by project number) and Azure subscriptions that use Claude. Product reports whether outsiders use something built on Claude and whether they can prompt the model, with a link and short description. Security names a contact reachable 24/7, who on Claude Platform has to be on the company's email domain.

Linking a cloud account can bring the question of internal use or customer use, and revising that answer later can require a support request.